A patent-landscape explorer answers one question with a long chain of web searches. Its developer assumed a long history could be condensed at most once per API call and sized the cost estimate on that basis.

The assumption fails with server tools such as web search. Threshold compaction (beta header `compact-2026-01-12`) on the Claude Messages API summarizes older context when input tokens reach a trigger, and with server tools it checks that trigger at the start of each sampling iteration. A single request can therefore be compacted several times.

How often depends on the trigger threshold and the amount of output generated. The threshold is set in the edit, for example `{"type": "compact_20260112", "trigger": {"type": "input_tokens", "value": 100000}}`, and defaults to 150,000 input tokens. Compaction steps are billed and count toward rate limits, so the estimate should sum all entries of `usage.iterations`.